Automatic recovery checks follow a trip of the Inference hooks circuit breaker, which stops enforcement after sustained webhook failures (Claude Enterprise only). They begin 3 minutes after the trip and run at most about once per minute. Each check is the synthetic prompt that **Test connection** uses: `source.application` is `config-test`, the request is signed as usual, and it holds no user content. Either valid verdict, allow or deny, resets the breaker and restores enforcement. A webhook failure keeps it tripped and the checks go on. Servers that handle only files must answer this prompt too.